No undo step exists after an organization attaches its own encryption key to a Claude product: removing the key is not possible, and neither is replacing it with a different one. The protection also looks forward only, reaching data written once the key has taken effect and nothing from before. Both conditions are commitments that come with customer-managed encryption keys (CMEK), in which Anthropic uses a customer-held key on certain data at rest.